It is reporting season, and an equity analyst named Tomás covers a dozen companies announcing results in the same week. For each one he has to read what management said, refresh his numbers, and notice anything that changes his reasons for holding a view on the stock.

Anthropic offers a pre-built agent reference architecture for this called Earnings reviewer, one of five in its research and client coverage group. Earnings reviewer reads transcripts and filings, updates models, and flags thesis-relevant changes, meaning changes that bear on the analyst's investment thesis.

It is one of ten templates for financial services work, each packaging the skills, tools, and data connections that a workflow needs. Tomás's firm can customize it to its modeling standards. According to Anthropic's guide for the financial industry, analysts review, iterate on, and approve the agent's outputs before anything moves downstream, so Tomás signs off on the updated models.